At a cruise line, the engineer in charge of the Claude account treats configuration like a draft: pick something, see what happens, revert if needed. The company has an itinerary chatbot for guests and a crew handbook assistant in separate organizations, and he plans to handle Anthropic's post-approval screens the same way.

Trial and error is a poor fit for Enterprise Frontier Safeguards (EFS, in beta) setup on Claude Platform. A company can't reverse these choices by itself:

- linking an organization to the company
- selecting **Customer use** for an organization
- accepting the terms

So the planning comes first. Before clicking the setup button in the Verification Portal, Anthropic's site for applying to programs, he should settle whether to accept the terms, how each organization is really used, and which organizations to link or create. Before accepting, he also needs to know what getting access changes for the linked organizations.